**Ruling out the plugin as the cause of errors**

While building a Claude Code plugin marketplace (a catalog directory that lists plugins), a failure could stem from either the catalog or a plugin in it. Clearing the plugin first removes that ambiguity, because later errors then point to the marketplace. Once `my-first-plugin` has been copied to `my-marketplace/plugins/`, check the copy in its new location and look for `✔ Validation passed` as the final output line. The shell command for this is `claude plugin validate` with the plugin's path:

```bash
claude plugin validate ./my-marketplace/plugins/my-first-plugin
```